**What does Anthropic actually suggest doing with Claude Code inside a CI/CD pipeline?**

Anthropic's "AI-native SDLC playbook", written by Louis Claxton and dated August 21, 2026, covers this in a CI/CD integration and deployment play under Stage 5: Deploy. (SDLC stands for software development lifecycle.) The play has four parts: run Claude Code non-interactively inside the pipeline, sandbox the execution so long-running agents run safely, expose deployment through MCP integrations, and rehearse the rollback paths before the agent ever needs them. The playbook contrasts this with traditional pipelines, which run deterministic scripts and leave anything that needs judgment waiting for a human, such as triaging a flaky test, writing the changelog, or working out why the build broke.